**The thinking configuration is part of the cached Claude prompt**

The thinking configuration of a Claude API request is rendered into the prompt, which ties it to prompt caching. Switching thinking modes invalidates cached message prefixes, and so does changing the budget in extended mode. Either change can also invalidate cached system prompts and tools. A different `output_config.effort` value can have the same effect, even when the text of the prompt has not been edited.